Claude Managed Agents, Anthropic's suite of composable APIs for building and deploying cloud-hosted agents at scale, is what Sentry used to extend its AI debugging agent, Seer. With it, the software monitoring company built end-to-end automation that begins when a bug is detected and ends in a merge-ready pull request. Sentry did this without building a custom agent runtime from scratch.